**Q: Pre-checks before the valuation task in initiating-coverage?**

A: Task 3 (Valuation Analysis) of the initiating-coverage skill, in Anthropic's anthropics/financial-services repository, opens with an input verification. Three checks come first: the financial model from Task 2 (Financial Modeling) exists, its file path or location is known, and its projected financials can be accessed. The model must then supply five things: 5 years of projected free cash flow (FCF), revenue projections, EBITDA projections, terminal year metrics, and balance sheet data covering debt, cash and shares. If verification fails, the instruction is to stop and complete Task 2 before proceeding.